While tidying his MCP server, Dmitri spots the server's URL in two security settings and plans to delete one as a duplicate. The code follows the MCP TypeScript SDK example for protocol version 2026-07-28:

```typescript
// passed to jwtVerify from jose
audience: MCP_SERVER_URL.href,
// passed to requireBearerAuth from @modelcontextprotocol/express
expectedResource: MCP_SERVER_URL,
```

The two settings do different jobs. The `expectedResource` option of `requireBearerAuth` refuses a token when the verifier function reports a different resource or none at all. It never looks at the token itself. Only the `audience` option of `jwtVerify` compares the token's audience, the server it was issued for, so Dmitri must keep it.

He should also check his installed version. `expectedResource` requires `@modelcontextprotocol/express` 2.0.2, and earlier versions ignore the option.